**If my Claude request has a hard deadline and it times out, should I retry?**

No. In `timed_stream()`, the Python SDK helper that Anthropic's latency optimization cookbook uses to send and time one streamed Claude API request, a deadline overrides retrying. When a deadline is set, either a timeout exception or a clock already past the deadline becomes a `TimeoutError` with no further attempt:

```python
timed_out = isinstance(e, (anthropic.APITimeoutError, httpx2.TimeoutException))
if deadline is not None and (timed_out or time.perf_counter() >= deadline):
    raise TimeoutError from None
```

Errors that would normally be retried get a second check. The helper waits 10 seconds between tries, so it gives up when that wait no longer fits:

```python
if deadline is not None and time.perf_counter() + 10 >= deadline:
    raise TimeoutError from None
time.sleep(10)
```

Here `deadline` is a `time.perf_counter()` reading, and both checks apply only when one was passed.